**If we pick a specific Claude model as our default, it stays pinned to that exact version forever, right?**

Not necessarily. In a Claude Enterprise organization that uses "Choose a specific model" for its default, the default may move to a newer version of that model when one is released.

You get notice and a choice. The Models page, found at Organization settings > Models, shows the date of the move ahead of time, and your organization can opt out of that update. If staying on the current version matters to you, look for that date on the Models page and opt out there's still time before it arrives.